A cleanup script that Arjun wrote in C# removes old skills and message batches and logs what went away. Every log line shows a generic identifier, so he prepends the resource kind by hand, and his webhook listener does the same.

Resource-named ID fields fit this job. Anthropic C# SDK 13.21.0 (2026-12-14) added fields such as `skill_id`, `message_batch_id` and `telemetry_destination_id` to delete responses and deprecated their `id`. It also added named IDs such as `session_id` to webhook event data and deprecated `data.id`. Version 13.23.0 (2026-12-18) brought the delete-response change to Claude Tag, and 13.24.0 (2026-12-21) brought it to more delete responses.

Arjun switches each read from `id` or `data.id` to the named field. For telemetry destinations the move went further: as of 13.22.0 (2026-12-16), the delete response has `telemetry_destination_id` instead of `id`.